# Support reply: resuming turns across AWS accounts

> We call Claude on Amazon Bedrock. One AWS account starts long turns, a second account finishes them the next morning, and some of the work goes through batch jobs. We use Converse. Will Resumable Messages fit?

Thanks for the detail. Resumable Messages, which lets a request continue a stopped turn by sending a resumption token, is in beta on Amazon Bedrock and uses the beta header `resumption-2026-10-08`. Your design needs several changes.

**The two accounts.** On the Claude API, only the organization and workspace that received a token may use it. On Bedrock, both `bedrock-mantle` and `bedrock-runtime`, the AWS account fills that role. The account that got the token must be the one that resumes.

**The next morning.** An ordinary token is good for 24 hours, counted from the response that returned it. A turn that stops at 18:00 can be resumed at 09:00 the next day. One that stops on Friday evening can't be resumed with that token on Monday.

**Batch jobs.** Requests inside a Bedrock batch inference job fall outside the feature. They receive no token and may not send one, so run resumable turns as regular requests.

**Converse.** On `bedrock-runtime` the feature is reached through the InvokeModel API alone. You can stream or not, but the Converse API isn't supported.

Two further limits are worth checking before you start. Resumable Messages isn't offered in AWS GovCloud. Message threads aren't offered on Bedrock at all, whether Resumable Messages is on or off, so don't plan around them.